`/code-review`, the pull request review command in the code-review plugin (anthropics/claude-plugins-official), sets rules for the parts of a GitHub code link in an inline comment. The repository name in the link must match the repository being reviewed. A `#` sign comes after the file name. The line range is written as `L[start]-L[end]`. The end of the command's sample link shows the last two rules together, pointing at lines 10 through 15 of `package.json`:

```
package.json#L10-L15
```